Two developers run a small bicycle repair shop's scheduling agent, their first such deployment. They want the smallest sensible set of checks on what customers can send it.

Anthropic's guide "Zero Trust for AI agents" sorts its controls into three tiers, and Foundation is the minimum viable security for smaller deployments or initial implementations. For input sanitization, meaning screening input before an agent sees it, the Foundation capability is basic input validation and length limits. It has three parts:

- Validate input formats against expected schemas, which define the shape an input should take.
- Enforce maximum lengths.
- Reject obviously malformed inputs.

The guide's reason is that agents cannot reliably tell legitimate instructions from malicious payloads embedded in user input. Agent inputs are freeform, but the guide says teams can still define schemas, cap lengths and reject known bad patterns before they reach the agent.